After a long afternoon of meetings, a policy writer returns to her desk and finds Claude Desktop showing "Your session has expired". She worries that her account was disabled and drafts an email to the help desk. She can delete it. In Claude for Government, this message is normal once the app has sat idle past the idle timeout that the tenant sets. The tenant is the agency's Claude for Government deployment, which holds its organizations and users.

The fix is simply to sign in again, which reconnects Claude Desktop. Help desk staff who see this report can tell users the same thing rather than treating it as a fault with the device or the account.